Halfway through a wedding-speech draft, the response from `claude-sonnet-5-5` stops, and the app's developer finds no token to resume it with.

With Resumable Messages (a Claude Platform beta, header `resumption-2026-10-08`), an unfinished turn lacking a usable resumption token has three ways forward. The app can retry, meaning it resends an earlier resuming request. It can start again without the turn's blocks. Or it can ask Claude to continue by sending a new `user` message after preparing the turn.

Two checks come first. When the context window is full, the conversation has to be shortened and the turn started again. When the stop reason is `end_turn` or `tool_use`, these three options aren't the procedure, because those stops have steps of their own.